**`egress.clusterCIDRs` and the default egress rules**

`egress.clusterCIDRs` lists addresses of yours that sandboxes must not reach in `cma-sandboxes`, the Helm chart for running each Claude Managed Agents (beta) session in its own Kubernetes pod. By default, the chart's network policies block those addresses along with private address ranges and the cloud metadata server. The public IPv4 internet stays reachable, and a prompt-injected agent can send what it reads to any reachable address.

```yaml
egress:
  clusterCIDRs:
    - 203.0.113.10/32     # your cluster's Kubernetes API endpoint
```